**Q: We host on GitLab, so I figured the `pr` fields in the Claude Code status line data are GitHub-only and useless to us. Still true?**

Not on Claude Code v2.1.234 or later. In a repository with a GitLab remote, Claude Code fills the `pr` fields of the status line JSON from the branch's open merge request, so `pr.number` is the merge request number. It also sets `pr.kind` to `mr`. That field is absent for GitHub pull requests, which lets a script tell the two apart.

For a merge request, `pr.review_state` follows its own mapping:

- `approved` when GitLab reports it mergeable
- `draft` for a draft
- `pending` for any other open state

So `approved` on GitLab signals that the merge request is mergeable.